A project document can be inspected without its content body by requesting its `/metadata` sub-path in Anthropic's Compliance API. Content and details come from a GET on the document's own path, and the same path accepts DELETE to remove the document for compliance purposes. These URLs identify the document by `{document_id}` alone and contain no project identifier:

```http
GET /v1/compliance/apps/projects/documents/{document_id}/metadata
GET /v1/compliance/apps/projects/documents/{document_id}
DELETE /v1/compliance/apps/projects/documents/{document_id}
```